An administrator of a Claude apps gateway may want one upstream reserved for certain teams, both in ordinary routing and during failover. As of October 30, 2026, with Claude Code 2.1.314, an upstream could name the identity provider (IdP) groups whose members may be sent to it, and developers outside those groups were kept off it, failover included. The field that holds those names is `groups`, and an upstream is not required to have one.